Every crash or hang on Windows gets its own saved report, so an Office failure during a Claude for M365 session can be looked up on disk. The report may be in the machine-wide folder, `C:\ProgramData\Microsoft\Windows\WER\ReportArchive`, or in the folder that belongs to the signed-in user, `%LOCALAPPDATA%\Microsoft\Windows\WER\ReportArchive`. An admin who finds nothing in one location should check the other. The Windows component that keeps these files is Windows Error Reporting.